**Worked Example: Asking Claude About Customer Conversations in Quo**

Consider a team that handles its customer calls and texts in Quo. Quo's Claude marketplace listing calls it a next-generation business phone system, one meant to help teams engage customers, collaborate internally, and scale communication with AI while keeping the personal touch. The team connects the Quo plugin to Claude and begins asking questions.

**First question: "Why are we losing deals?"** This is one of three sample questions in the Quo listing. It matches the listing's claim that users can ask Claude about customer interactions to find where opportunities may be lost.

**Second question: "What complaints show up most often?"** Here the team is looking for patterns in what customers are saying, the other result that the listing says such questions can uncover.

**Third question: "What do customers love about our service?"** This one looks for patterns as well, on the positive side.

For questions like these, the listing says Claude can search, analyze, and summarize the conversations to surface insights.

The plugin gives Claude nine tools. Two are named for fetching conversation content: `fetch-call-transcripts` and `fetch-messages`. Three are named for listing: `list-users`, `list-inboxes`, and `list-contacts`. The other four are `get-contact`, `create-contact`, `update-contact`, and `send-message`.